**Q: If an expected message in Anthropic's shared accumulator fixtures has a field set to `null`, a result that leaves the key out entirely should still pass, shouldn't it?**

It should. The shared accumulator fixtures in anthropics/anthropic-sdk-php assert that the expected message in `<case>.json` is a deep subset of the message accumulated from the stream, and under those rules an expected `null` is a wildcard. It matches any encoding of "no value": JSON null, an absent key, or a language's zero value. An omitted key therefore satisfies an expected `null`, even though the general rule for expected objects says that every key must be present in the actual value and match recursively.